**`allowed-tools` is not a restriction**

`allowed-tools` in a Claude Code skill's SKILL.md frontmatter pre-approves tools; it does not confine Claude to them. Consider this setting:

```yaml
allowed-tools: Read, Grep, Glob, Bash
```

While the skill is active, those four tools run without a permission prompt, and Claude keeps access to everything else. If the skill's instructions lead Claude to edit or write a file, that call goes through your normal permission settings. When the field is omitted, nothing is pre-approved and the normal permission model applies to every tool.